To tell the `web_search` tool in Claude Managed Agents roughly where a user is, a developer supplies a city, a region, a country, a time zone, or a combination. Each field is optional, but an object holding only `"type": "approximate"` is not enough, since one or more must be filled in. Countries are written as two uppercase ISO 3166-1 letters such as `US`, and time zones as IANA names such as `America/Los_Angeles`. The object goes on the tool's `configs` entry as `user_location`:

```json
"user_location": { "type": "approximate", "country": "US" }
```